**Questions about Priority Tier in Claude usage and cost reports**

These answers apply to the beta Usage and Cost Analytics API for organizations that hold a Priority Tier commitment, meaning an amount of committed capacity.

*Why do some tokens show up in usage but not in cost?*
Requests served under the commitment are reported by `GET /v1/organizations/analytics/usage` with `service_tier: "priority"`. On `GET /v1/organizations/analytics/cost` their token cost is zero, since the commitment already covers them.

*Does `list_amount` reveal what those tokens would have cost?*
It does not. Ordinarily `list_amount` is the cost at list prices, and `amount` is the cost after discounts and before credits. Committed priority tokens contribute zero to both fields. The rest of a row's `cost` object consists of `currency`, which is always `"USD"`, and `requests`.

*Where is the commitment fee?*
It is billed separately and is absent from this data. A sum of `amount` over all rows therefore leaves the fee out.

*Can a priority request still generate a charge?*
Yes. When such a request uses web search, the search is billed at the standard rate.

*What happens past the committed capacity?*
Requests beyond it are both served and priced at the standard tier.

*How can usage and cost be compared?*
The cost endpoint accepts the filters, dimensions, and time buckets that the usage endpoint accepts, so the same range and `group_by[]=service_tier` can be sent to each. Cost rows are sorted by `amount` unless `order_by` is set to `list_amount` or `time`.